A digital agency runs three client projects under one Claude API organization: a winery's pairing guide, a gym's class finder and a bookstore's gift advisor. Each project has its own workspace. The lead developer assumed that each workspace therefore came with a separate allowance from Anthropic, and keeps a script that tallies usage per client.

The Claude API enforces its service-configured limits at the organization level, so those limits apply to the three projects together. For control over one project, the agency can set user-configurable limits on its organization's workspaces, which sit alongside the organization-wide ones.

When usage reaches a spend limit set on a workspace, requests return HTTP 400 with error type `invalid_request_error` and a message starting `You have reached your specified workspace API usage limits`. Raising or removing that limit restores access sooner.